**Claude on Amazon Bedrock and the AWS security boundary**

Claude on Amazon Bedrock, the AWS-managed way to call Claude models through an API, keeps three things within the AWS security boundary: inputs, outputs, and inference. Anthropic describes that boundary as one the customer controls. Running everything inside it, Anthropic says, supports international data locality, which is one of the main features it lists for the Bedrock option.